"Set up and govern Claude" is a page on Claude Academy that gathers resources for administrators who are rolling Claude out to their organization. Its scope covers four areas: identity, governance, spend, and enablement. The page opens with starting points such as the enterprise admin guide and a course on rollout decisions, then lists further guides, and ends with a reference list of Help Center articles on topics such as single sign-on, audit logs, and Enterprise billing.